**Configuration review: five proposed settings for a third-party Claude Desktop deployment**

An administrator submitted the plan below for a third-party (3P) deployment. The comments check it against Claude Desktop v18.19841.1 (2026-12-01).

*Proposal 1: set `replacesBuiltinTools` on two `managedMcpServers` entries.*
Change this. The release added the field so that web fetch could get every page through the organization's own MCP tool, but it belongs on a single server. With two, web fetch turns off.

*Proposal 2: turn on `codeSessionRetentionIncludeSshAndWsl`.*
Confirm the intent first. This setting arrived off by default. It deleted idle SSH and WSL sessions from the computer, without undo, 7 days past the `codeSessionRetentionDays` period, or usually 37 days if work waited or might still run. It could also end Claude Code on SSH hosts.

*Proposal 3: leave `skillScanningEnabled` alone, because scanning is now generally available.*
The Beta label was removed, but skill scanning stays off until an administrator turns it on. Enable it if the goal is to scan.

*Proposal 4: list the home folder in `allowedWorkspaceFolders`.*
Note the side effect. Where the home folder or a folder above it was listed, Cowork and Chat stopped loading `~/.claude/CLAUDE.md` and `~/.claude/rules`. Move instructions for all Cowork tasks into Global instructions in Settings.

*Proposal 5: rely on `claudeAiImport.exportEnabled` when users change computers.*
This is acceptable with caveats. Exports began to hold designs and slide decks too (beta). Import brought them only if the new computer allowed them and the user chose "Import as my own", and comments and script-saved data were not included. Removing that import deleted them, along with any later changes.